A user who prefers the older style of Claude project can keep making them after a Team or Enterprise organization enables the public beta of the new version. Existing classic projects don't move, and one list holds both kinds. In the New project dialog in chat or Cowork, one option starts out on whenever Projects is on for the organization. Switching off that option, Project coordinator, creates a classic project.